Users of a podcast show-notes service sometimes report that a follow-up instruction "never reached the agent." The backend, written in Python, passes those instructions to a Managed Agents session as events, and the developer has been adding print statements around each send to find out what happened.

OpenTelemetry tracing in the Anthropic SDK replaces the prints. With Managed Agents, the SDK traces the requests that the developer's own code sends, and events sent to a session are among them. Each request becomes a span, a record of one operation, which can nest inside the backend's own traces.

To get this, the developer runs `pip install --upgrade anthropic`, registers a tracer provider before the first call, and calls the SDK from inside one of the backend's spans. For Managed Agents, SDK tracing is available with all models on the Claude API, Claude Platform on AWS, and Claude Models on Google Cloud (Anthropic managed).